A language tutoring app begins each lesson in English, then needs to tell Claude halfway through that the rest should be in Spanish. The developer, working on Amazon Bedrock's `bedrock-runtime` endpoint with Claude Sonnet 5, wants to drop that instruction in at the point where the lesson changes.

The feature for this is mid-conversation system messages: system instructions placed partway through a conversation. On `bedrock-runtime` they are offered through the InvokeModel API, for select models. Claude Sonnet 5 is not one of them, so the app cannot use the feature as it stands.

There are two ways forward. The developer can migrate to a supported model, choosing from those listed for Amazon Bedrock (`bedrock-runtime`) in the feature's availability list. The alternative is to stay on Claude Sonnet 5 and put the instruction in the request's top-level `system` field.